Read-only content queries and write operations for agentic content pipelines are two levels of access that AI clients can have to Contentful. Choosing between them is done by switching individual tools on or off, one tool at a time. The Claude marketplace page for the Contentful MCP plugin calls this feature of the Contentful Remote MCP App "Granular Tool Control."